**My understanding is that the Expedia plugin completes the whole reservation inside Claude. Correct?**

No, the booking itself happens on Expedia. The Expedia plugin for Claude covers the planning stage: searching hotels and flights with real-time prices and availability, and comparing the options. When you are ready to book, you continue to Expedia and do it there.

That step is also where rewards come in. According to the plugin's listing in the Claude marketplace, you earn Expedia One Key rewards when you book, but only on eligible bookings, so a given reservation has to qualify. The plugin is currently available for travelers in the US.